**Questions and Answers: Examining an Existing Timebase Atlas Model**

*Which component of the Timebase Atlas plugin describes how a model is organized?*
That is explain-model. Given a Timebase Atlas domain or library, it reads the structure and explains it in plain language. The explanation covers the type hierarchy, what each type carries, how the types relate to one another and which libraries the domain or library builds on.

*How does the plugin answer a specific question, such as what lies downstream of a piece of equipment?*
The query-atlas component handles this by writing Cypher and running it with `ExecuteCypherQuery`. Its range includes what exists, what is connected to what, and impact traces in both the upstream and downstream directions. The domain that it answers questions about is a compiled one.

*Can a domain be checked without being altered?*
Yes. The reviewer component checks a domain or library and reports findings without changing anything. Its listing counts three uses, among them a check before a change, to see whether the plan conflicts with or duplicates something that already exists, and a check after a change.

*How do these three differ?*
Each has a different output. An explanation of structure comes from explain-model, answers drawn from Cypher queries come from query-atlas, and findings from a check come from reviewer.

*Does the Claude marketplace listing flag any data transfer?*
It does for one component. The component named Atlas, included in the Timebase Atlas plugin, carries the label "Sends data to another service."